**Q: Once I've registered an MCP events webhook, I figured it just stays there. Does my app have to do any upkeep or cleanup?**

Upkeep is needed, but the client SDK does it. Webhook subscriptions run under a TTL, so the non-normative SDK guidance in SEP-3415 (MCP Events extension, created 2026-10-05) has the SDK run a background refresh loop that calls `events/subscribe` again before the `refreshBefore` value the server returned. If the server granted a subscription with no expiry, the loop drops to an occasional health-check cadence. On every refresh the SDK inspects `deliveryStatus` to detect delivery failures.

For cleanup, cancel the subscription, as in the proposal's illustrative Python SDK:

```python
await sub.cancel()
```

The SDK then calls `events/unsubscribe` for eager cleanup.